An image that worked in a small Claude API request can be refused once the request grows past 20 images, because a tighter dimension limit then covers every image in it. Avoiding this on all platforms means either limiting width and height to 3,000 px or less for each image, or capping the request at 20 image and document blocks. The rejection arrives with the current pixel limit spelled out in its message, which refers to "many-image requests", and its type is `invalid_request_error`.